In Claude structured outputs, `additionalProperties` is the JSON Schema keyword that governs unlisted keys on an object, and the only value allowed for it is `false`. As a result, Claude can return only the keys that a developer has declared. Each key belongs either in the schema's `properties` or, when an SDK builds the schema, in a field of the class or schema passed to that SDK.